**I've always treated any lower bill as a win. Why did my reviewer reject an effort cut on our Claude app that saved a little?**

In an eval-driven cost-reduction search, a small saving does not by itself pass the cost-margin gate. The candidate has to be strictly cheaper than the incumbent beyond a margin you registered in advance, and a saving inside that margin fails. Cost must also be measured at the stated pricing basis: which price sheet, whether cache-adjusted, promo or standard. The same run's reported cost can diverge severalfold across bases, so lock the basis up front. Check your effort cut against the registered margin on that basis; it also needs to pass the quality-band and mechanism gates.